**Costs rose after a harmless-looking release**

After a Tuesday deployment, a tax-form walkthrough app stops benefiting from Claude prompt caching. The release touched a prompt template, a tool description and a formatting utility, and any of them could be the cause. An engineer starts dumping request bodies to files so that he can compare them by eye.

Cache diagnostics on Claude Platform does this comparison. Prompt caching works by reusing a prompt prefix from a recent request, so a change in that prefix can produce a miss. Cache diagnostics compares a request with your previous one and reports where the prompt prefix changed, in order to explain the miss. With that location, the engineer can tell which of the three edits affects the part of the prompt that differs between consecutive requests, and fix that one.